**Workspace**, the filter on the OpenTelemetry settings page in the Claude Console, has a different correct value for each of two jobs. With it on **All**, you click a destination, edit the **Workspaces** section and press **Save**. With it on one specific workspace, a user who holds the organization's developer role and is Workspace Admin there can open **More actions** in a destination's row and add that workspace to a **Selected** destination or remove it. The Workspace Admin role doesn't exist in the Console on Claude Platform on AWS.